Before a construction firm's project managers start in Cowork, the Owner, Ibrahim, drafts a memo about what staff may do by themselves: build their own add-ons, pass them to coworkers, or offer them to the whole company. He would prefer settings to a memo.

On Claude Team and Enterprise plans, the **Policy** tab of **Plugins & skills** in **Organization settings** holds those switches. They cover whether members can:

- create and add their own plugins and skills
- share them with each other
- publish them to the organization

Ibrahim opens https://claude.ai/admin-settings/skills?tab=policy and sets each one to match his memo. Two more switches are on that tab. **Skill and plugin security scanning** turns on the security scan whose result the **Inventory** tab shows. Another switch turns plugins and skills off for everyone in the organization.